**Q: Named my server `workspace` and it never loads. Why?**

That name is reserved. Claude Code keeps the names of its built-in MCP servers for itself, including:

- `workspace`
- `claude-in-chrome`
- `computer-use`
- `Claude Preview`
- `Claude Browser`

The last two both name the built-in server that the preview pane of the Claude Code desktop app uses.

When your configuration defines a server with a reserved name, Claude Code skips it at load time and shows a warning asking you to rename it. Trying to create one with `claude mcp add` fails earlier, because the command rejects a reserved name with an error. Give the server a different name to clear the problem.